The PlanetScale plugin includes database skills that, according to its Claude marketplace listing, give Claude deep knowledge of eight areas. These are schema design, indexing strategies, query optimization, transaction handling, sharding patterns, VSchema setup, online DDL operations and production-safe migration workflows. The skills cover MySQL, PostgreSQL, Vitess and Neki, PlanetScale's sharded Postgres offering.